**Organization label** appears in the dialog box that adds a Google Cloud KMS key as a customer-managed encryption key (CMEK), on Claude Platform and on Claude Enterprise alike. It shows the label that your key must have. Check that the key carries it, paste the key's full resource name into **Key resource name**, and click **Add**. A key without the label fails verification. On Claude Enterprise, adding the key can't be undone.